A URL can lead to far more content than expected: a 500 kB research paper PDF takes about 125,000 tokens. Because content that Claude's web fetch tool brings into the conversation context is billed at standard token costs on the Claude API, an accidental large fetch can be expensive. The protection is a limit suited to your use case and budget, set with the tool's `max_content_tokens` parameter.